A status dashboard at a drone photography studio shows three different version numbers for what the team thinks of as one piece of software, the link between Claude and its flight-log tools. A developer files a bug titled "half-finished upgrade".

Different numbers can be correct for the Claude Enterprise MCP tunnel stack. The release number is the Helm chart version, and each image has a version of its own. Release 3.0.0 (December 15, 2026) paired these:

| Component | Name | Version |
| --- | --- | --- |
| Helm chart | `tunnel` | `3.0.0` |
| Tunnel client image | `tunnel-client` | `v0.4.9` |
| Proxy image | `tunnel-gateway` | `v1.0.0` |

A dashboard showing exactly this set is consistent with release 3.0.0. The useful check is whether each version and digest matches the ones listed for the release. For a `helm` install, `helm list -n mcp-tunnel` shows the chart version.